**`OTEL_LOG_TOOL_DETAILS=0` and plugin names in telemetry**

`OTEL_LOG_TOOL_DETAILS=0` keeps the names of third-party plugins and their skills out of Claude Code's OpenTelemetry data. It matters because Claude Code 2.1.348 changed OpenTelemetry cost, token and API request data to include those names when the user is signed in to Claude.

```
OTEL_LOG_TOOL_DETAILS=0
```